The Sourcegraph plugin for Claude Code accepts plain-language prompts in addition to its slash commands, `/sourcegraph:sg-search` and `/sourcegraph:sg-file`. Its marketplace listing gives three example prompts:

- "Search for all uses of the deprecated handleAuth function and show me which repos still depend on it."
- "Find recent commits that modified database migration files across all backend repos."
- "Trace where the UserSession type is defined and list every file that references it."